**What does the opening request look like in Python if retrieval must happen on every question, and where do I read the search query from?**

Force the tool call with `tool_choice`, naming your search tool. Here `knowledge_base_tool` is your custom tool definition named `search_knowledge_base`, and `messages` holds the user's question:

```python
response = client.messages.create(
    model="claude-opus-5",
    max_tokens=1024,
    tools=[knowledge_base_tool],
    tool_choice={
        "type": "tool",
        "name": "search_knowledge_base",
        "disable_parallel_tool_use": True,
    },
    messages=messages,
)

tool_use = next((block for block in response.content if block.type == "tool_use"), None)
if tool_use is not None:
    tool_result = search_knowledge_base(tool_use.input["query"])
```

The `tool_use` block isn't always first in `response.content`, so iterate to find it. Its `input["query"]` value feeds your own search function, which should return `search_result` blocks for Claude to cite.